Some Python constructs have no direct TypeScript equivalent, so the toml 0.10.2 port needed one fixed answer for each. Missing data is `null` and never `undefined`, while an optional argument defaulting to `None` is written `param?: T`. Integers and floats share `number`, with a `TODO(port)` marker past `Number.MAX_SAFE_INTEGER`. Type tests keep their order as `typeof`/`instanceof` narrowing. Dictionaries are plain objects typed `Record<string, TomlValue>`; their insertion order makes `ordered.py`'s `OrderedDict` variant a no-op shim, which is ported 1:1 anyway, with a comment. The answers sit in section 2 of `examples/run1-toml/RULEBOOK.md` in anthropics/code-migration-kit-with-claude-code.